An operations lead at a small law firm has installed the ip-legal plugin from Anthropic's claude-for-legal repository and wants to write a one-page cheat sheet for the staff: what to type for renewal tracking, and where the data is kept. The portfolio skill is called as `/ip-legal:portfolio`, and its argument hint is `[--report [--days N] | --add | --update | --audit]`. The forms look like this:

```
/ip-legal:portfolio
/ip-legal:portfolio --report --days 180
/ip-legal:portfolio --add
/ip-legal:portfolio --update
/ip-legal:portfolio --audit
```

`--report` lists deadlines, `--add` enters a new asset, `--update` records a filing or status change, and `--audit` runs a health check. The register, the list of IP assets the skill works from, is the file `~/.claude/plugins/config/claude-for-legal/ip-legal/portfolio.yaml`, which the skill tells Claude to read.